**Which kinds of types in the Anthropic Java SDK skip the builder pattern, and how do I get instances of those?**

Two kinds skip it: unions and enum-like classes. Most request and response classes have a builder and a `toBuilder()` method for making modified copies, but these two kinds have neither.

- **Unions:** call one of the class's static methods. For `ContentBlockParam`, one such method is `ContentBlockParam.ofText()`.
- **Enum-like classes:** use a constant. For `Model`, an example is `Model.CLAUDE_OPUS_5_6`. When the value you need has no constant, call `of()` on the class.

A constant goes straight into the builder of an ordinary class:

```java
MessageCreateParams params = MessageCreateParams.builder()
    .model(Model.CLAUDE_OPUS_5_6)
    .maxTokens(1024L)
    .addUserMessage("Hello, Claude")
    .build();
```